**Development Partner Program and model training**

The Development Partner Program is the exception to Anthropic's rule on training with commercial data. Anthropic does not use the data shared through its commercial products, such as Claude for Work (Team or Enterprise plan) and the Anthropic API, to train its models, unless the customer chooses to participate in this program. The rule concerns commercial products; consumer products such as Claude Free, Pro and Max are addressed separately.